"ultrathink" is a word that, according to Kashyap Coimbatore Murali's Claude Code ROI guide, triggers Claude's maximum thinking budget for complex analysis in Claude Code. The thinking budget is the amount of tokens set aside for reasoning. The guide places the word at the top of a four-level hierarchy, "think" < "think hard" < "think harder" < "ultrathink", in which each level increases the tokens allotted to that budget.